# Migration checklist: from the Claude Enterprise report endpoints to `/analytics/usage` and `/analytics/cost`

Use this list when a Claude Enterprise integration calls `usage_report`, `cost_report`, `user_usage_report` or `user_cost_report` under `/v1/organizations/analytics/`. These four Claude Enterprise Analytics API endpoints are legacy, although Anthropic still supports them. Their newer counterparts are the two endpoints of the Usage and Cost Analytics API, which is in beta.

**Leave these as they are**

- [ ] The key your integration already sends.
- [ ] Date validation: the earliest date, the 456-day lookback and the 31-day span are identical.
- [ ] Cursor handling and any throttling built around the organization-level rate limit.
- [ ] The names of metric fields, amount fields, user `actor` fields and `data_refreshed_at`.
- [ ] Filter and dimension names and values, apart from the two exceptions marked below.

**Edit these**

- [ ] Add `anthropic-beta: analytics-usage-cost-2026-08-24`. No other header is new.
- [ ] Rename `bucket_width` to `time_bucket_width`. The values are the same, but the new parameter is optional, whereas `usage_report` and `cost_report` defaulted to `1d`. Pass `time_bucket_width=1d` explicitly if you want daily rows.
- [ ] Supply `ending_at` on every request that sets `time_bucket_width`. It was optional on `usage_report` and `cost_report`.
- [ ] Break per-minute queries into pieces of 24 hours or less. Those two legacy endpoints accepted `1m` buckets across as many as 31 days.
- [ ] Exception one: replace `user_ids[]` with `actor_ids[]`. The tagged `user_...` IDs go in unchanged.
- [ ] Exception two: update comparisons against the Claude Tag product value. Responses now say `product: "claude_tag"` where the legacy reports said `"claude-tag"`. A `products[]` filter works with either spelling, so the edit matters in code that reads responses.